A freelance consultant is about to set up automated social posting for a bakery client and wants to know in advance how the assistant tends to go wrong. The place to look is `reference/gotchas.md` in the social-content-engine skill, which belongs to Anthropic's small-business plugin in the GitHub repository anthropics/knowledge-work-plugins. Its full path is `small-business/skills/social-content-engine/reference/gotchas.md`. The file lists common failure modes for the skill. Each entry gives a reason the mistake matters, then a bad example and a good example. Entries include rebuilding the calendar instead of extending it, writing a caption before reading the voice profile, restating a Shopify price from memory, generating a Canva design for an email row, and generating designs without a budget plan. Reading the paired examples shows the consultant what a correct run looks like.